Idle connection timeouts can make a Claude API request fail before any response arrives. Developers who build a direct integration with the API can lessen that effect, on some networks, by setting a TCP socket keep-alive. Code that goes through the Anthropic SDK has this covered by the library, which sets the TCP keep-alive socket option itself.